# Deciding whether function results are cleared

Across a series of Claude API requests, a developer may want to control whether function results stay in the context or get cleared. That choice, along with the broader question of how Claude handles context from one request to the next, is configured through `context_management`, an optional parameter that appears on the beta `POST /v1/messages/count_tokens` endpoint. A single request has to choose between it and the conversation-summarizing `compaction` parameter, since the two cannot be set together.